TextToQuant is a Claude marketplace plugin that turns plain English trading ideas into backtests on real market data. It also lets users author custom indicators from Claude and then use those indicators in their strategies. Its listing names three languages for writing a custom indicator: Pine Script, JavaScript and Python.